**How to add Cohere reranking to contextual embeddings in Python**

These steps follow the function `evaluate_db_rerank` in the Claude Cookbook guide "Enhancing RAG with contextual retrieval" (September 13, 2024). They assume `db` is a `ContextualVectorDB`, the guide's store of chunks embedded with generated context. The example intentionally sits on contextual embeddings alone and leaves out the contextual BM25 hybrid search, which keeps the pipeline simpler.

1. **Create the client.** The code imports the `cohere` package and reads a Cohere API key from the `COHERE_API_KEY` environment variable, so set that variable first.

```python
import os
import cohere

co = cohere.Client(os.getenv("COHERE_API_KEY"))
```

2. **Over-retrieve.** Ask the vector database for 10x the number of results you need. For a final list of 10, that means 100 chunks.

```python
semantic_results = db.search(query, k=k * 10)
```

3. **Build the documents.** Give the reranker each chunk's original text together with its contextual description, which supplies richer evidence for precise relevance judgments.

```python
documents = [
    f"{res['metadata']['original_content']}\n\nContext: {res['metadata']['contextualized_content']}"
    for res in semantic_results
]
```

4. **Score the candidates and keep the best.** Cohere's `rerank-english-v3.0` model scores all of them, and `top_n=k` limits the response to the highest-scoring k.

```python
rerank_response = co.rerank(
    model="rerank-english-v3.0", query=query, documents=documents, top_n=k
)

retrieved_docs = []
for r in rerank_response.results:
    original_result = semantic_results[r.index]
    retrieved_docs.append(
        {"chunk": original_result["metadata"], "score": r.relevance_score}
    )
```

Each `r.index` points back into `semantic_results`, which is how the reranked entry is matched to its chunk metadata.